**Briefing for administrators: controls added in Claude Code 2.0.17 to 2.0.32**

*Subject:* settings and policies relevant to organizations that run Claude Code, Anthropic's terminal-based coding tool.

**Network traffic.** Version 2.0.17 made OTEL (OpenTelemetry) support the `HTTP_PROXY` and `HTTPS_PROXY` variables. It also widened `CLAUDE_CODE_DISABLE_NONESSENTIAL_TRAFFIC`, which from that release disables the fetching of release notes.

**MCP servers.** Support for an enterprise managed MCP allowlist and denylist arrived in 2.0.22. Separately, 2.0.30 enabled SSE MCP servers on the native build.

**Sandboxing.** A sandbox mode for the BashTool was released in 2.0.24 on two platforms, Linux and Mac. The sandbox has an escape hatch named dangerouslyDisableSandbox. With 2.0.30, the `allowUnsandboxedCommands` sandbox setting became available to disable that escape hatch at policy level.

**Startup messages.** Announcements can be displayed on startup through the `companyAnnouncements` setting, which 2.0.32 added.

**Minimum versions**

| Need | Introduced in |
|---|---|
| OTEL support for `HTTP_PROXY` and `HTTPS_PROXY` | 2.0.17 |
| Enterprise managed MCP allowlist and denylist | 2.0.22 |
| BashTool sandbox mode on Linux and Mac | 2.0.24 |
| `allowUnsandboxedCommands` | 2.0.30 |
| SSE MCP servers on the native build | 2.0.30 |
| `companyAnnouncements` | 2.0.32 |

The sandbox and its policy setting shipped in different releases, so an installation between 2.0.24 and 2.0.28 had the sandbox mode without `allowUnsandboxedCommands`.